`chat-on-message`, `recording-change` and `caption-message` are events of the Zoom Video SDK for Web, each the single entry of its category (Chat, Recording and Transcription) in the Zoom plugin's reference table. `chat-on-message` fires when a chat message is received, `recording-change` when the recording state changes, and `caption-message` when transcription text is received.

```javascript
client.on('chat-on-message', (payload) => {
  console.log(`Chat from ${payload.sender.name}: ${payload.message}`);
});

client.on('recording-change', (payload) => {
  console.log('Recording:', payload.state);
});
```